**`UserMessageParam`, `OfAssistant`, and `ofUser`: role selection in the Claude API C#, Go, and Java SDKs**

`UserMessageParam` (C# v13), `OfAssistant` (Go v2), and `ofUser` (Java v3) each fix a message's role, replacing the role field that earlier majors had you set.

```csharp
new UserMessageParam { Content = "Hello, Claude" }
```

```go
anthropic.MessageParam{OfAssistant: &anthropic.AssistantMessageParam{Content: blocks}}
```

```java
MessageParam.ofUser("Hello, Claude")
```

C# also accepts `new UserMessageParam("Hello, Claude")`, and every role class converts implicitly to the `MessageParam` union. The Go literal omits `Role`. Java adds `ofAssistant` and `ofSystem`, and no longer has `MessageParam.builder()` or `toBuilder()`.